The monthly Claude API bill for a real-estate listing generator jumped after an engineer moved a deadline earlier. The app uses hedged requests: when a call is still running at the deadline, it starts a second attempt and keeps whichever finishes first. Every task that reaches the deadline pays for that second attempt, so the extra cost grows with the share of tasks that reach it. An early deadline catches many ordinary tasks, and a later one catches fewer. The engineer can count how many recorded tasks run past a proposed deadline to see the share that would be paid for twice. Cancelling the slower attempt once the other finishes reduces the extra charge. Hedging remains suitable only for operations that are safe to run twice, such as drafting listing text.